**A conversation about a style guide that would not stay unchanged**

Two engineers run Claude Managed Agents on a self-hosted environment, with a Python `EnvironmentWorker` executing tools in their own container. They attached a memory store holding a style guide and marked it `read_only`.

*Nadia:* The agent rewrote a line of the guide with `bash`, and the next tool call saw the new line. Is `read_only` broken?

*Tom:* No. On a self-hosted environment that setting stops uploads and nothing else. The files on our disk can still be edited, and the rest of the session reads the edited version until the store next changes that memory.

*Nadia:* So the real guide is safe?

*Tom:* The store itself is, since the edit never goes up. Anthropic hosts it and keeps its version history. What the agent touched is the working copy that the worker downloaded under `/mnt/memory/`, and that copy is ours while the session lasts.

*Nadia:* Ours in what sense?

*Tom:* We decide its file permissions, and if two sessions share a filesystem, keeping them apart is our job too.

*Nadia:* I want the agent unable to change even what it sees locally.

*Tom:* Then we have two choices. We disable `bash`, or we mount the memory path read-only. This agent needs `bash` to run the linter, so the mount is the better fit.

*Nadia:* Would the `ant` CLI worker behave differently?

*Tom:* It doesn't mount memory stores at all. Only the Python, TypeScript and Go SDK workers support them. Self-hosted sessions on Claude Platform on AWS or Claude Models on Google Cloud (Anthropic managed) can't use memory stores either.